**Could somebody paste a complete Python example that prints the AWS and Anthropic request IDs plus Claude's reply on Claude Platform on AWS?**

Call the Messages API through `with_raw_response`, which gives you the headers. This uses the beta `AnthropicAWS` client from `anthropic[aws]` with Claude Opus 5.6:

```python
from anthropic import AnthropicAWS

client = AnthropicAWS()

response = client.messages.with_raw_response.create(
    model="claude-opus-5-6",
    max_tokens=1024,
    messages=[{"role": "user", "content": "Hello!"}],
)

print(response.headers.get("x-amzn-requestid"))  # AWS request ID
print(response.headers.get("request-id"))  # Anthropic request ID

message = response.parse()
print(message.content)
```

Here `response` is the raw response, so `response.parse()` is the step that turns it into the message whose `content` you read. Quote `x-amzn-requestid` to AWS support or look it up in CloudTrail, and give `request-id` to Anthropic support.